Before registering an MCP (Model Context Protocol) server with the Claude Code CLI, decide how far it should reach. A server needed by you alone, in the one project you are working in, requires no extra option, because that reach is the default `local` scope. One that should follow you into every project while staying private calls for `--scope user`. One that your teammates should also get calls for `--scope project`. In all three cases the command that writes the server's details to a configuration file is `claude mcp add`.